When a status page tracks a software project whose workstreams are pull requests, one thing really changes from the base template: the PRs get X.Y numbers. Everything in `SKILL.md` keeps applying. Beyond that convention, the guidance for such projects consists of instructions for pulling PR state, a fragment for writing up an individual PR, and an optional menu for heavyweight projects. This guidance is the file `swe.md`, part of the project-artifact skill in `plugins/project-artifact` of Anthropic's anthropics/claude-plugins-official repository.